**Who decides how long our worker's logs are kept when we run Claude Managed Agents on self-hosted sandboxes? I expected a retention setting from Anthropic to govern them.**

You decide, under your own policies. With self-hosted sandboxes (beta), conversation content and tool outputs pass through your worker and stay in your environment. Retaining, redacting, or deleting that data, including whatever lands in your logs, is your responsibility.

Anthropic has no visibility into what the worker does with session content once it has been delivered. From that point the content is outside Anthropic's data lifecycle controls, so Anthropic cannot enforce retention on it. Any expiry or redaction for those logs has to be something you set up yourself.